Claude Opus 5.6 calls for a check before you set up Enterprise Frontier Safeguards (EFS), a beta feature on Amazon Bedrock: look at how data retention works for that model on Bedrock. EFS normally goes live when you connect your own Amazon S3 bucket. If AWS confirms that zero data retention is on for Claude Opus 5.6, no bucket is needed for that model.